Lucy Petrenko builds firmware tooling, and partway through Claude's follow-up on her pull request, Claude Code prints `Cannot prompt because user interactivity has been disabled`. She starts searching for how to install something that stores git passwords.

She doesn't need to set one up. During a watch, the ongoing pull request work that `/ship` or `/steward` starts, this particular message tells her that git already has a credential helper. Git needed a sign-in for the remote and couldn't ask her for it from inside the watch.

What she does is open a second terminal in the same checkout and run this shell command:

```bash
git push --dry-run --no-verify origin HEAD
```

When git asks for a sign-in there, she provides it, which saves one that git can use without asking.